An administrator at a translation bureau automates a weekly inventory of the organization's Claude workspaces. The script's output is always one row shorter than what she sees in the browser, and she has started adding that row by hand.

The missing row is the default workspace. List Workspaces, an endpoint of the Admin API for managing an organization, omits it unless the request passes `include_default=true`. Adding that parameter brings it into the results.

The browser view behaves differently. The Workspaces page of the Claude Console, at `platform.claude.com/settings/workspaces`, lists the default workspace along with the others and shows each identifier in the **ID** column. Either route gives the value that goes in the `anthropic-workspace-id` header, which Claude API requests made with an organization-scoped key must include.